**Q: I'm new to all this and saw that Rakuten has a Code with Claude session about something called "AI-nization." Is it basically a success story, or does it get into the hard parts too?**

It is described as covering both. The description of Rakuten's Code with Claude session says it shares "the wins and challenges" that Rakuten encountered while driving AI-nization across the company, and it promises "real examples from production." Three topics are listed. One is how Rakuten evaluates models to maximize business value. Another is how the company turns AI memory into a corporate asset. The third is Rakuten's argument about why the ceiling is set by how work is structured rather than by model intelligence.